**Managing one group's Claude Code managed settings**

Deleting an RBAC (role-based access control) Group's Claude Code managed settings through the Claude API also takes that group out of `rbac_group_order`, so a single `DELETE` does both. Giving a group settings for the first time and replacing existing ones share one method, `POST`, while reading them uses `GET`. All three operations are beta Organization endpoints on a URL that ends in the group's ID:

```
/v1/organizations/claude_code/managed_settings/rbac_groups/{rbac_group_id}
```